**`workflow_run.error` and unlisted workflow limits**

`workflow_run.error` is the event that a Claude Managed Agents client (beta) gets when a workflow, an agent-written program that runs many agents, exceeds one of the server's unlisted limits. These exist in addition to the published limits on threads, agents, lifetime and open runs. The outcome depends on timing. If the workflow is over such a limit when the agent starts the run, the server refuses the start and no run exists. If the run goes over one later, the event arrives and the run can then end with `unknown_error`.